Saving the workbooks and slide decks that Claude's Skills create takes one extra step after the API call. In the Claude Cookbook's financial applications notebook (October 15, 2025, Anthropic Python SDK 2.0.0 or later), the `create_skills_message` helper passes the response to a download utility and returns both the response and the download results. That utility, `download_all_files`, is imported from the cookbook's `file_utils` module rather than from the `anthropic` package.

```python
from file_utils import download_all_files

def create_skills_message(client, prompt, skills, prefix=""):
    response = client.beta.messages.create(
        model="claude-sonnet-5-5",
        max_tokens=4096,
        container={"skills": skills},
        tools=[{"type": "code_execution_20250825", "name": "code_execution"}],
        messages=[{"role": "user", "content": prompt}],
        betas=[
            "code-execution-2025-08-25",
            "files-api-2025-04-14",
            "skills-2025-10-02",
        ],
    )
    results = download_all_files(client, response, output_dir=str(OUTPUT_DIR), prefix=prefix)
    return response, results
```